**Q: What sets off the doc-coauthoring skill?**

Three kinds of cue are listed in the skill's `SKILL.md` file, found at `skills/doc-coauthoring/SKILL.md` in Anthropic's anthropics/skills repository on GitHub. The first is a user mentioning the writing of documentation, with phrases such as "write a doc", "draft a proposal", "create a spec" or "write up". The second is a user naming a specific doc type: "PRD", "design doc", "decision doc" or "RFC". The third needs no particular phrase, since it applies whenever the user seems to be starting a substantial writing task. These cues tell Claude when to offer the skill's structured workflow for writing a document together with the user.